The Plugins page of the Claude marketplace, at claude.com/marketplace/plugins, is a directory of plugins for Claude. It describes them with one line: "Bring the tools you already use into every Claude conversation." The page shows a count of 2453 plugins. Its listings include entries for CrowdSec, CKEditor 5, Informatica Intelligent Data Management Cloud and Val Town.